Trimming a hillclimb eval report to cost and latency takes one JSON file and no adapter code. Unconfigured, the renderer would show those two (`cost_usd`, `latency_s`) along with `in_tokens`, `out_tokens`, `web_searches` and `tool_calls`. The built-in adapter forwards two keys when it finds them in `.claude/hillclimb/<flow>/_state.json`: `metrics` for the grading criteria and `perf_fields` for the runtime columns.

```json
{
  "perf_fields": [{ "id": "cost_usd" }, { "id": "latency_s" }],
  "metrics": [{ "id": "correct", "kind": "binary" }]
}
```